Crossbeam Skills is a plugin in the Claude marketplace, listed at claude.com/marketplace/plugins/crossbeam-skills. Its listing describes it as a set of "Ready-made Claude Skills for partnership and go-to-market teams." The skills come already written, and they draw on partner and ecosystem information from Crossbeam. The intended users are people who manage partnerships and people who run go-to-market (GTM) work. The listing page carries an "Add to Claude" button for the plugin.